Noah maintains a spreadsheet of which tools his university department's staff asked to use in Claude, who decided and when. He retypes each decision by hand after approving it.

A successful (HTTP 200) call to the Admin API's Approve Connector Request endpoint, `POST /v1/organizations/connector_requests/{directory_connector_id}/approve`, already returns those details as a Connector Request object, which gathers members' requests for one directory connector. Its fields are:

- `type`: `"connector_request"`
- `status`: for example `"approved"`
- `blocked`: whether members are prevented from asking
- `connector_id`: the organization's Connector
- `created_at` and `latest_requested_at`: the earliest and most recent ask
- `directory_connector`: the connector requested
- `resolution_id`, `resolved_at` and `resolved_by`: the decision, its time and who made it

The Connectors API is in beta (`anthropic-beta: ce-connectors-2026-09-16`), for Claude Enterprise organizations only and unavailable with HIPAA readiness enabled.